A product manager scanning a list of user reports wants to tell at a glance which are defects, which are ideas and which are compliments, without opening each one.

Reports filed through `tres-request-skill-update`, the feedback skill of the TRES Finance plugin for Claude Code, carry that signal in their title. When Claude calls the TRES MCP tool `save_ai_conversation_feedback`, the `headline` argument is a concise summary of at most 80 characters, prefixed with a category label in brackets. The skill lists seven prefixes:

```
[Bug]  [Feature]  [Improvement]  [New Skill]  [MCP Issue]  [Praise]  [Feedback]
```

A report that something is broken starts with `[Bug]`, a proposal for an entirely new skill starts with `[New Skill]`, wrong data from the TRES MCP starts with `[MCP Issue]`, and a compliment starts with `[Praise]`.